Sticky notes on a whiteboard track tool requests at an animation studio: waiting, yes, no. A developer wants a digital board that sorts the cards itself and shows how many people each decision answered.

For a Claude Enterprise organization, the columns come from the Connectors API. Each entry from `GET /v1/organizations/connector_requests`, or from `GET /v1/organizations/connector_requests/{directory_connector_id}` for one connector, has a status of `pending`, `approved` or `denied` and shows who decided. A Compliance Access Key with `read:compliance_org_data` can read it while the Compliance API is on. The API is in beta, needs `anthropic-beta: ce-connectors-2026-09-16` on every request, and isn't available with HIPAA readiness enabled.

The headcount comes from the Activity Feed, which takes `read:compliance_activities` or `read:org_audit`. On an `admin_connector_request_resolved` activity, `resolved_count` is the number of waiting members that one decision answered.